**Getting run results when the agent's turn fails**

A failed agent turn leaves a Claude Managed Agents (beta) client two options: take each dynamic workflow run's result from its `workflow_run.status_ended` event, or prompt the agent onward with a `user.message`. First confirm that the session hasn't gone `running` again by itself, because in that case the agent is handling a run's ending notice and the next idle is the one to examine. This applies to an idle with `retries_exhausted`, which is not completion and can precede or follow the reading of the notice.

```python
client.beta.sessions.events.send(
    session.id,
    events=[{"type": "user.message", "content": [{"type": "text", "text": "Please continue."}]}],
)
```